A platform engineer at a logistics company wants to send a change to the Anthropic Terraform provider, which manages an Anthropic organization and Claude Managed Agents resources as code. He wrote the change during working hours for his team, and he suspects the company may hold rights in it. He asks his manager whether his own signature is enough.

The provider's CONTRIBUTING.md addresses this case. When someone contributes on behalf of an employer, and that employer may have rights in the contribution, the employer should sign Anthropic's Corporate CLA, the company version of the Contributor License Agreement. The way to arrange it is to contact opensource-cla@anthropic.com. Both conditions describe his situation, so he passes the address to his manager so that the company can write to Anthropic and arrange the signing.